Rebuilding a complete message from streamed events by hand is unnecessary in TypeScript, since each turn's stream can supply the accumulated message itself. When the beta tool runner in Claude's TypeScript SDK is created with `stream: true`, its iterations produce `BetaMessageStream` objects, one for every turn of the automated tool loop. Read the events from the stream as they come, then await `finalMessage()` on the same object to obtain what Claude sent in that turn.

```typescript
// runner was created with client.beta.messages.toolRunner({ ..., stream: true })
for await (const messageStream of runner) {
  for await (const event of messageStream) {
    console.log("event:", event);
  }
  const turnMessage = await messageStream.finalMessage();
  console.log("message:", turnMessage);
}
```